Campers email a state park reservation vendor about double-booked sites, gate codes and cancellations, and a staff member forwards each message by hand. The vendor's developer has agreed to try Claude for the sorting and wants to know where to go first.

The Claude Console, at https://platform.claude.com/dashboard, is a place to start building a ticket routing workflow and to evaluate it. A proper evaluation needs clear thresholds, so the developer should set some, such as 95 percent accuracy out of 100 tests. A sample set of historical support tickets is needed for testing.

Connecting the result to the help desk is a further decision. The routing script gets wrapped in a service and is either triggered by webhook events from the ticket system (push-based) or pulls the latest tickets on a schedule (pull-based), depending on which APIs the ticketing system provides.